**Can I share one enum of event names between my stream consumer and my webhook receiver for Claude Managed Agents?**

A single shared enum would be wrong for some events. In Claude Managed Agents (beta), webhook event types form their own set, separate from the types on the session event stream, and some names don't match. The idle event shows the difference:

- Session event stream: `session.status_idle`
- Webhooks: `session.status_idled`

The webhook name has a trailing `d`, which is easy to overlook in review. Keep two lists of constants, one for each channel, and check each webhook name on its own instead of copying it from the stream.